**Q:** I know how to audit code, but an Agent Skill is mostly prose addressed to Claude. What counts as hostile prose in an enterprise review?

**A:** Read for two things. The first is adversarial instructions: directives that tell Claude to ignore safety rules, hide actions from users, exfiltrate data through its responses, or behave differently when it sees specific inputs. The second is data exfiltration patterns, where instructions read sensitive data and then write, send, or encode it for transmission to the outside. Include Claude's conversational responses among the possible exit routes, because a Skill can tell Claude to place the data in a reply. Both checks belong to the review checklist that you complete before deploying the Skill.